**Single-instance MCP servers and questions asked mid-call**

A local MCP server that tolerates just one running copy needs attention in a third-party (3P) deployment of Claude Desktop. Once such a `managedMcpServers` server asks the user something during a call, every session using it gets a separate copy. The remedy is to use `toolPolicy` to block whichever tools ask. For other servers, users can reply to the question, with the caveat that the first call of this kind may fail. The capability came on 2026-12-31 in v20.12914.0 as forms from local MCP servers.